`inline_agents` is a member of both `workflows` and `subagents` in the `multiagent_20261001` block of Claude Managed Agents (beta), and in each place it defaults to `{"type": "enabled"}`. The copy under `workflows` permits a dynamic workflow, a program that runs many agents in phases, to define agents of its own. The copy under `subagents` permits the agent to delegate to agents it defines itself, in addition to the listed agents on its roster. The type is not offered on Amazon Bedrock. Written out in Python, the defaults are:

```python
"workflows": {"type": "enabled", "inline_agents": {"type": "enabled"}},
"subagents": {"type": "enabled", "inline_agents": {"type": "enabled"}},
```